Footnotes that send a reader to a page of a PDF manual can be built from citation data in a Claude API response. For PDF documents, a citation reports page numbers, as `StartPageNumber` and `EndPageNumber`, and the quoted wording, as `CitedText`. The C# SDK type with those members is `CitationPageLocation`, reachable through `TryPickCitationPageLocation` on each citation of a text block.

```csharp
foreach (var citation in text.Citations ?? [])
{
    if (citation.TryPickCitationPageLocation(out var p))
        Console.WriteLine($"pp. {p.StartPageNumber}-{p.EndPageNumber}: {p.CitedText}");
}
```